Three settings files on disk can feed the TypeScript Agent SDK, and each has a short name. The file `~/.claude/settings.json` holds a user's global settings and is called `'user'`. The version-controlled `.claude/settings.json`, shared across a project, is `'project'`. The file `.claude/settings.local.json` holds local project settings, becomes gitignored once Claude Code saves a setting there, and is `'local'`. Together these names form the `SettingSource` type, which selects what gets loaded through the `settingSources` option.

```typescript
options: { settingSources: ["user", "project"] }
```